**Planning the sprint for our Claude Fable 5 to Claude Fable 5.1 switch. My guess: lots of time on prompts, none on config since we keep the same effort value. Reasonable?**

Flip those estimates. Prompts written for Claude Fable 5 should perform well on Claude Fable 5.1 as they are, though a handful of behavioral differences are worth checking against what you observe. The effort setting is what needs fresh work. Effort level names don't map to the same amount of thinking from one model to another, so the value you chose on Claude Fable 5 may no longer be the best trade-off. Repeat the sweep on Claude Fable 5.1: begin at the default, `high`, and test `low`, `medium`, `xhigh`, and `max` on your evals.